An organization that cannot satisfy the data retention requirement of Claude Opus 5.6 still has a recommended path away from Claude Opus 4.5. Anthropic's notice of November 23, 2026 directed such organizations to Claude Opus 5.5 (`claude-opus-5-5`), while everyone able to meet the requirement was told to adopt Claude Opus 5.6 (`claude-opus-5-6`). Choosing the fallback does not make the Claude Opus 5.6 migration guide irrelevant: most of its listed changes, though not necessarily all of them, carry over to Claude Opus 5.5.